**How should a burst rule handle late Security posture activities?**

*Most of my Compliance API Activity Feed rules window on storage time. For the one catching many attestation changes by one person, do I count by storage time too?*

No, count by `created_at`, which measures the person's pace rather than your ingestion's:

```sql
type == "org_security_control_attestation_updated"
AND actor.type == "user_actor"
| group by organization_uuid, actor.user_id over a sliding 1 hour of created_at
| where count(distinct id) >= 10
```

Storage time still decides when to alert. Count across every activity you have stored, and alert only for a group containing an activity stored since the rule's last run. A late arrival then joins a burst whose other activities you stored earlier. The 10 and 1 hour are examples.